Qualified Health uses Claude to identify patients who qualify for life-saving treatments but would otherwise go undetected. That description comes from Anthropic's case study summary on the Claude healthcare solutions page. The page also quotes Justin Norden, MD and co-founder of Qualified Health, who says: "Safety is non-negotiable in healthcare. Anthropic has been a clear leader in building models with strong safety foundations."